In a sales-negotiation simulator, a scripted buyer answers Claude automatically, and the script fires its next line as soon as it learns the identifier of the streaming reply. Some of those follow-ups fail with a 404 error.

The simulator uses message threads, a Claude API beta (header `message-threads-2026-08-12`) that keeps the conversation on the server, so each turn sends only new messages and the previous response `id`. With streaming, that `id` shows up early, in the `message_start` event, but it isn't ready to use yet. A previous response that is still generating is one cause of the `thread_not_found` error.

The script should save the `id` at `message_start`, keep reading until `message_stop`, and only then send the buyer's line with this field:

```json
"thread": {"type": "continue", "previous_message_id": "<previous id>"}
```